To avoid hardcoding, the developer of a bakery's preorder site fills the token verifier's list of allowed signature types straight from Claude's published login settings. The list ends up with two entries.

It should hold one. For signing in with Claude, a Beta Service, the discovery document at `https://identity.anthropic.com/users/.well-known/openid-configuration` lists both `ES256` and `RS256` under `id_token_signing_alg_values_supported`. Each app uses just one of them. ID tokens, the signed JWTs that identify the person, use ES256 unless the app is switched to RS256 in the Claude Console.

The bakery never changed that setting, so its verifier should accept ES256 only. An app that has been switched accepts RS256 only. The one exception to accepting a single algorithm is the period during a switch.